By Wednesday, a real estate agent named Carla keeps running out of Claude usage. She has been launching a separate job for each listing description, then continuing one endless thread for unrelated errands such as tax questions.

The cause lies in how Claude Cowork consumes usage. Multi-step tasks, like ones that run code, create files, or use connected apps, use more than quick questions do, because each step Claude takes uses tokens.

Carla can make three changes. She groups related work into one task, such as all of the week's listing descriptions together. She starts a new conversation for unrelated work, so Claude isn't carrying extra context. She checks her usage in Settings > Usage at claude.ai/settings/usage. It also helps to tell Claude when she needs only a quick answer rather than a file or finished deliverable.